# Troubleshooting: a mod you installed in Claude Code seems inactive

**Symptom.** You installed a mod (a plugin that runs code inside Claude Code), but some or all of its hooks never run.

**Check the trust prompt.** In an interactive session in a directory you haven't trusted yet, no mod loads until you answer that prompt.

**Check for safe mode.** A session started with `claude --safe-mode` has users' mods turned off. The flag is useful in the other direction too: starting in safe mode lets you check whether a user's mod caused a problem. Your organization's own mods stay on in safe mode from v2.1.326.

**Read `/plugin`.** The built-in guard, `sec-default@builtin`, loads on machines with managed settings or `managed-mcp.json`, and in sessions on `/login` credentials for a Team or Enterprise plan. By default it passes over a user's hooks on certain events, including `classic.<Event>` settings hook events, `prompt.compose`, `prompt.section`, `prompt.context` and `prompt.attachment`. On v2.1.299 or later, the plugin's details and the **Errors** tab name those hooks as the mod registered them:

```text
Its hooks on classic.Stop, prompt.section do not run here: where an organization manages Claude Code, these events pass over the plugins you install
Only a plugin that counts as your organization's own runs hooks on these events. An administrator sets that up in managed settings
```

**Consider the cases without a note.** A `tool.describe` hook is passed over for the descriptions of your organization's tools, and `/plugin` stays silent. `session.append` has a similar case. Hooks filtered to `door=attachment`, `door=hook-context` or `door=compaction` don't run by default (`door` is the kind of stored row). An unfiltered `session.append` hook by default never receives those rows, and no note reports it.